**I have my Anthropic key, so I should be able to run the Claude Cookbook's Pinecone RAG example as is, right?**

One key isn't enough. The February 2024 Python notebook on retrieval-augmented generation (RAG) with Pinecone needs three: a Claude API key, a free Pinecone API key for the vector database, and a free Voyage AI API key for the embedding model. It also installs four libraries first.

```python
%pip install anthropic datasets pinecone-client voyageai

# Insert your API keys here
ANTHROPIC_API_KEY = "<YOUR_ANTHROPIC_API_KEY>"
PINECONE_API_KEY = "<YOUR_PINECONE_API_KEY>"
VOYAGE_API_KEY = "<YOUR_VOYAGE_API_KEY>"
```

Replace each placeholder with your own key. The Pinecone and Voyage clients created later in the notebook read `PINECONE_API_KEY` and `VOYAGE_API_KEY` respectively.